Some Inference hooks failures in Claude Enterprise never bring the circuit breaker closer to tripping. While shadow mode is on, so that verdicts come back without blocking, no error counts at all. In any mode, a fault within Anthropic's systems, usually with your AI security server never contacted, is ignored by the breaker and shows as `DlpWebhookRelayError` · `relay_error`. Also ignored is an endpoint URL that is unparseable or isn't `https://` on port 443, which prevents the request from being sent and shows as `DlpWebhookBlockedError`.